**What each onboarding step leaves in the Claude for Manufacturing profile**

The `onboarding` skill of the Claude for Manufacturing plugin builds a plant's config profile in numbered steps. Several of them fill a specific part of the profile.

**Step 1: systems and ERP scope.** Each system category gets a line with a state, and skills go by that state instead of the vendor name. An ERP is "live" when its line says `live (supported)`, whether it is Oracle NetSuite or Infor M3. The same step fills the ERP scope, following `erp-scope.md`. It records the record types checked, the plant's subsidiary, locations and parts, where the part revision lives, which cost field means what, where production work orders come from, which source wins when a connector and an export overlap, and how long an RFQ may wait. Any unanswered line says **not set** and joins the gaps list.

**Step 2: documents.** Every file read here gets a row in `### Documents read at setup`, under the columns File, Identified as, Fed and Status. A later run uses the table to tell where a value came from.

**Step 3: exports.** Export files are identified and listed one per row in `### Export files`. The user confirms each identification. A file that was dragged into the conversation is given the cadence `manual`, which suits user-started runs but cannot support a scheduled skill.

**Step 12: connector options.** When a system's options are deferred, its line is marked `connector options not reviewed`.

**Ongoing: normalizations.** Beneath the ERP scope sits `### Approved normalizations`. The `data-consolidate` skill appends to it on each yes.